**WSL as the Windows route to `ant`**

Windows Subsystem for Linux (WSL) is where Windows users can install `ant`, the CLI used with Claude Managed Agents self-hosted sandboxes (beta). The curl installer for macOS and Linux works inside it:

```bash
curl -fsSL https://platform.claude.com/install/ant.sh | sh
```

One caution follows from this arrangement. After signing in with the CLI inside WSL, run your code inside WSL too, so that the code finds your sign-in.